`on('tool.call', () => ({ result: 'ok' }))`, written inside a Claude Code mod test, stands in for Claude Code and answers every tool call itself, so no tool actually runs. With that handler in place, the test fires tool calls through `$.tool.call`, and the mod's own `tool.call` hook handles them:

```typescript
on('tool.call', () => ({ result: 'ok' }))

await $.tool.call({ tool: 'Bash', command: 'ls' })
await $.tool.call({ tool: 'Read', file_path: 'README.md' })
```